`claude-opus-4-8` shows how the aliases of current Claude models are spelled: the friendly name is Claude Opus 4.8, and a hyphen stands where the version number has a dot. Whole-number versions carry no minor part, giving `claude-fable-5`, `claude-mythos-5`, `claude-opus-5` and `claude-sonnet-5`. The pattern helps with reading an alias, but IDs should never be constructed from it, since an incorrect ID causes a Claude API error. The Models API returns both spellings, here in the Python SDK:

```python
m = client.models.retrieve("claude-opus-4-8")
m.id             # "claude-opus-4-8"
m.display_name   # "Claude Opus 4.8"
```